An instruction that limits correction narration tells Claude Opus 5 which of its own earlier errors deserve a mention. Claude Opus 5 narrates corrections to its previous statements more than prior models do, and that can be undesirable in user-facing products. This wording restricts the narration to corrections that matter:

```text
Only correct an earlier statement when the error would change the user's code, conclusions, or decisions. State corrections plainly and briefly, then continue the task. For slips that change nothing for the user, make the fix and move on without noting it.
```